The owner of an IT repair business logged activity on a promising lead this morning, then noticed it had slipped down the ranked list by afternoon. He wants to know what pulled the number down.

The cause is the recency penalty in the lead-triage skill of Anthropic's Small Business plugin. The skill subtracts points from a HubSpot lead's composite score, the 0–100 total, according to how recent the last activity was. Activity under 24 hours ago costs −25, activity 1–3 days ago costs −10, and activity 4–7 days ago costs −5. Nothing is subtracted once the last activity is more than 7 days old. The date comes from `notes_last_updated`, which HubSpot labels "Last Activity Date". His lead carries the full −25 today, and with no further activity the penalty reaches 0 after seven days have passed.